# Choosing an organization service in the Anthropic Go SDK

Each service in this guide is in beta and is reached through `client.Beta.Organization` in the Anthropic Go SDK. Pick by the object you need to read or change.

**The workspaces of a telemetry destination.** Use `TelemetryDestinations.Workspaces`. It offers `List` to see them, `Add` to add one and `Remove` to take one off, and it has no other methods.

**Webhook endpoints for the organization.** Use `Webhooks`, which works under /v1/organizations/webhooks. It provides `New`, `Get`, `Update`, `List` and `Delete`, plus `RegenerateSigningSecret`, for six methods in total.

**Project tag keys.** Use `Apps.ProjectTagKeys` to look keys up. `List(ctx, params)` reads /v1/organizations/apps/project_tag_keys into a `*pagination.PageCursor[anthropic.BetaProjectTagKey]`, and `Get(ctx, projectTagKeyID, query)` reads /v1/organizations/apps/project_tag_keys/{project_tag_key_id} into a `*anthropic.BetaProjectTagKey`. Both are GET requests, and the service has no method of its own for creating, updating or deleting a key.

**The tags on one Claude project.** Use `Apps.Projects.Tags`. Given a `claudeProjectID`, `Get` fetches the tags with GET and `Update` changes them with POST, both at /v1/organizations/apps/projects/{claude_project_id}/tags. Either call returns `*anthropic.BetaProjectTags`.

**The Claude Code managed settings configuration.** Use `ClaudeCode.ManagedSettings.Configuration`. Its path, /v1/organizations/claude_code/managed_settings/configuration, contains no identifier, and its methods accept none:

```go
cfg, err := client.Beta.Organization.ClaudeCode.ManagedSettings.Configuration.Get(ctx, query)
```

Here `query` is an `anthropic.BetaOrganizationClaudeCodeManagedSettingConfigurationGetParams`. `Update(ctx, params)` sends POST to the same path, and both methods return `*anthropic.BetaClaudeCodeManagedSettingsConfiguration`.